# Preparing a Python research agent for threshold compaction

An agent that runs web searches for hours can outgrow its context window. Threshold compaction, a Claude Messages API beta, lets the API summarize older context on its own once input tokens hit a trigger. Three preparations matter for this kind of agent.

**1. Give the system prompt its own cache breakpoint.** Send `system` as a list of text blocks and put `cache_control` at its end. Cached separately from the conversation, the prompt keeps being read from cache through repeated compactions, and each compaction writes only its summary as a new entry. With the Python SDK and Claude Opus 5.6:

```python
client = anthropic.Anthropic()
messages = [{"role": "user", "content": "Help me build a website"}]
response = client.beta.messages.create(
    betas=["compact-2026-01-12"],
    model="claude-opus-5-6",
    max_tokens=16000,
    system=[
        {
            "type": "text",
            "text": "You are a helpful coding assistant...",
            "cache_control": {"type": "ephemeral"},
        }
    ],
    messages=messages,
    context_management={"edits": [{"type": "compact_20260112"}]},
)
```

Swap in the agent's own system text and first message.

**2. Expect more than one compaction per request.** With server tools such as web search, the API checks the trigger at the start of every sampling iteration. Depending on the threshold and on how much output is generated, a single call might compact several times.

**3. Budget for the summary step.** Writing a summary takes an extra sampling step, and it counts toward both rate limits and billing. The response lists it in `usage.iterations` as a `compaction` entry ahead of the main `message` entry, each carrying its own `input_tokens` and `output_tokens`. The top-level `usage.input_tokens` and `usage.output_tokens` add up only the non-compaction iterations, so a cost tracker must total every entry in `usage.iterations`.